An ID that Claude returns can be resolved by application code into a record that the product already holds, and the end customer then receives that record instead of free text. The Claude API feature behind this pattern is structured outputs, one output guardrail for offerings classed as non-promptable because their product enforces limits. The limit is absent wherever the schema has an open text field. With some models, the feature is among those a customer-managed key turns off or changes, so check the key's effects.